**Pull request comments: a Kustomize shutdown runbook for a Claude Enterprise MCP tunnel**

The install is deployed with Kustomize through `kubectl apply`, and its install name is `tunnel-eu`. The proposed runbook for stopping a compromised tunnel stack contained:

```bash
kubectl delete deployment,replicaset -n mcp-tunnel -l app.kubernetes.io/instance=mcp-tunnel --cascade=orphan
helm uninstall mcp-tunnel -n mcp-tunnel
```

**Comment 1: right starting point.** Installs managed with `kubectl apply`, Kustomize included, or with Argo CD follow the Helm instructions wherever their tool has none of its own.

**Comment 2: wrong name.** The Helm commands assume the name `mcp-tunnel` and `values.yaml` unless a step says otherwise. This install must put `tunnel-eu` in place of `mcp-tunnel` in each step and command.

**Comment 3: remove `helm uninstall`.** That line is left out for `kubectl apply` and for Argo CD. If this install moves to Argo CD, also turn off automated sync before running anything.

**Comment 4: two commands are missing.** Add the deletion of the gateway pods and the final pod listing.

**Comment 5: state the precondition.** These commands cut open calls and run only once an Owner has archived the tunnel. Run earlier, they could leave an attacker's tunnel client as the sole connection.

The revised version:

```bash
kubectl delete deployment,replicaset -n tunnel-eu -l app.kubernetes.io/instance=tunnel-eu --cascade=orphan
kubectl delete pod -n tunnel-eu --grace-period=1 \
  -l app.kubernetes.io/instance=tunnel-eu,app.kubernetes.io/component=gateway
kubectl -n tunnel-eu get pods
```

**Comment 6: say what to do with the listing.** A tunnel pod in the output means running the commands again. The setup pods of a failed setup Job may stay until the stored credentials are deleted. Finished pods of the certificate renewal CronJob may stay only on Argo CD, so that exception doesn't cover this install.